**How do I get Claude Code's actual system prompt in the Claude Agent SDK? Syntax for TypeScript and Python, please.**

Use the `claude_code` preset. It is the system prompt that the Claude Code CLI itself uses, and it contains tool usage instructions along with security and safety instructions. You must ask for it, because the SDK otherwise uses a minimal prompt that covers only tool calling.

TypeScript, inside the `options` passed to `query()`:

```typescript
systemPrompt: { type: "preset", preset: "claude_code" }
```

Python, inside `ClaudeAgentOptions`:

```python
system_prompt={"type": "preset", "preset": "claude_code"}
```

In both languages the preset optionally takes `append`, which adds your own instructions on the end.